**What Anthropic needs from a customer at each stage of EFS setup on Google Cloud**

Setting up Enterprise Frontier Safeguards (EFS), which is in beta, on Google Cloud's Agent Platform involves Anthropic at more than one point. The stages below show what the customer has to bring.

Before contact, the customer decides which procedure fits. A business that intends to provide EFS to its own customers uses the Google Cloud setup steps for platforms. The stages described here are for the regular Agent Platform setup.

At first contact, the customer asks its Anthropic account team for access and for the setup guide. The Anthropic sales team is the contact for customers that lack an account team. One disclosure precedes the rest: if any Claude model in the customer's projects has data retention or data sharing switched on, Anthropic must be told first.

At configuration, the customer turns to the data controls API, also in beta, to set keys and buckets. The call is made on the Claude API, although the project itself uses Agent Platform. Three things are required:

- The customer has a Claude Console organization that is not managed through a cloud provider.
- The customer can prove ownership of the projects involved. A project counts if it sends requests, and it also counts if it holds a key or a bucket.
- Anthropic has approved the setting of keys and buckets.

The setup guide explains how to meet each of these requirements.